An `Interrupt` hook in Claude Code (v2.1.335 or later) runs after an interrupt ends Claude's turn in the main conversation. Its `timeout` defaults to 30 seconds, and it does not hold up the user, who can submit the next prompt while the hook is still running. Two situations skip the hook entirely: Claude Code is in the process of exiting, or the user interrupts the turn by sending queued messages with `Ctrl+Enter`.